# Code review: adding an event type to a Claude API organization webhook endpoint

**Change under review.** An organization webhook endpoint (a beta Claude API feature, owned by the organization rather than a workspace) currently receives `external_key.failed` and `external_key.recovered`. The author wants it to receive `external_storage.failed` as well and sends this body to `POST /v1/organizations/webhooks/{webhook_endpoint_id}`:

```json
{"enabled_events": ["external_storage.failed"]}
```

**Blocking comment.** This drops the two key events. The update operation is partial at the level of fields: whatever you omit from the body stays as it is, so `url`, `name`, `description` and `state` are safe here. Within `enabled_events`, though, nothing is merged. The list you send replaces the whole set. Name every event type the endpoint should keep:

```json
{
  "enabled_events": [
    "external_key.failed",
    "external_key.recovered",
    "external_storage.failed"
  ]
}
```

All three values are valid. They are among the seven event types that `enabled_events` accepts.

**Second comment.** The cleanup step in the same change tries to unsubscribe from everything with this body:

```json
{"enabled_events": []}
```

An empty list does not clear the set. The API leaves it unchanged, so the endpoint keeps receiving the same event types. To stop deliveries, send `{"state": "disabled"}`, and accept that events occurring while the endpoint is disabled are never delivered.

**Suggested check.** A 200 response returns the `BetaOrganizationWebhookEndpoint` object, with `id`, `created_at`, `description`, `disabled_reason`, `enabled_events`, `name`, `state`, `updated_at` and `url`. Compare the returned `enabled_events` with the intended list. Also keep `anthropic-beta: webhooks-2026-10-07` on both calls, since a request without it returns `404`.